**Our LLM gateway logs show occasional `400` responses to Claude Code, but nobody sees an error and MCP tools work. Could tool search be behind this?**

It could be. With `ANTHROPIC_BASE_URL` pointing to a gateway, tool search, which defers MCP tool definitions until needed, is on by default, and requests carry `defer_loading` fields and `tool_reference` blocks. On v2.1.305 or later, Claude Code can respond to a `400` or `422` by resending the request without tool search.

A successful retry is silent. Nothing appears on screen, MCP tools load upfront, and you have nothing to fix. Claude Code does attempt tool search again later, and that attempt costs one more rejected request.